`GET /v1/tunnels/{tunnel_id}/certificates` is the List Tunnel Certificates endpoint of the Claude API. Given the ID of a tunnel in the path, it returns the certificates registered on that tunnel. The endpoint belongs to the Tunnels API, which Anthropic offers as a research preview, so every call must carry the header `anthropic-beta: mcp-tunnels-2026-06-22`. Because of its preview status, the endpoint may change without a deprecation period.